**Getting one Claude Tag bundle target by ID**

*Look up one target on a Claude Tag bundle by ID, TS SDK. Method and endpoint?*

In the Anthropic TypeScript SDK, the method is `client.beta.organization.claudeTag.bundles.targets.retrieve`, which is in beta. Its endpoint is GET /v1/organizations/claude_tag/bundles/{bundle_id}/targets/{target_id}. With `client` as the SDK client, `targetID` as the target's ID and `params` as the request parameters, you write:

```ts
const target = await client.beta.organization.claudeTag.bundles.targets.retrieve(
  targetID,
  { ...params },
);
```

It returns a `BetaClaudeTagBundleTarget`, the same type that `targets.create` returns. Watch the argument order: the path includes {bundle_id}, yet the first positional argument is the target's ID, and the params object comes after it.